In the sprint plan at a drone-mapping company, the task is marked "blocked, nothing to do until we hear back." The team submitted an application to Anthropic from a link supplied by the vendor of its Claude-based documentation tool, and the page shows **In review**.

There is work available. Anthropic sends the decision on an Enterprise Frontier Safeguards (EFS) application by email, and review can take several weeks. In the meantime, the application's page in the Verification Portal, Anthropic's site for applying to programs, shows when to expect the decision. It also lists anything that the company needs to answer or try again, so someone should check it.

A company that plans to use EFS, which is in beta, should use the wait to prepare for the program requirements. They can take time to meet, and setup asks the company to confirm them.